**`project_number` path parameter**

`project_number` is the string path parameter of the Claude API beta endpoint `GET /v1/organizations/providers/google/projects/{project_number}/data_controls`, which returns encryption key and storage bucket settings for Claude on Google Cloud's Agent Platform. It takes the Google Cloud project's number, such as `123456789012`, and not its project ID. Your organization must have proved that it owns the project you name.

```http
GET /v1/organizations/providers/google/projects/123456789012/data_controls
anthropic-beta: google-managed-data-controls-2026-09-01
```